# Connect tokens and setup tokens in Claude Enterprise MCP tunnels

Two kinds of token appear on an MCP tunnel's page in claude.ai. An Owner or Primary Owner creates both, and they grant different powers.

| | Connect token | Setup token |
| --- | --- | --- |
| Created under | **Connect tokens** | **Setup tokens** |
| Lifetime | Selected under **Expires in** | 1 day, or 7 days if selected under **Expires in** |
| Displayed | Once | Once |
| Risk | A tunnel client that connects with it can receive any request for the tunnel | Its holder can add or revoke a CA on the tunnel |

The connect token is what a tunnel client uses to connect. The Owner gives it a name, copies it, and records the expiry date so that it can be tracked.

The setup token solves a certificate problem. The tunnel stack includes a proxy, `mcp-proxy`, which needs a server certificate issued by a certificate authority (CA) that the tunnel trusts. The stack's setup component is able to create the CA and the certificate, and then add the CA to the tunnel through the tunnel certificate API, which is in beta. That last action uses the Owner's setup token. An engineer who brings their own certificates has no use for a setup token, and the Owner skips creating one.

Tokens travel to the engineer through the organization's secrets manager. The Owner also gives the engineer the tunnel's ID and domain.

When an existing tunnel gets another install, no new tunnel is created. The Owner opens the existing tunnel's page and creates a new connect token named for that install.